**`Workflow` tool in the TypeScript Agent SDK**

`Workflow` runs a dynamic workflow, which is a script that orchestrates many subagents in the background and returns one consolidated result. The tool is available in Agent SDK v0.3.149 and later. Although `WorkflowInput` marks every field optional, a call needs at least one of `script`, `name` or `scriptPath`.

```typescript
type WorkflowInput = {
  script?: string;
  name?: string;
  scriptPath?: string;
  args?: unknown;
  resumeFromRunId?: string;
  title?: string;       // ignored
  description?: string; // ignored
};
```